**Q: How do I show my lead that cleaning up our history-rewriting code didn't make our Claude Fable 5.2 agent worse? We already score it with an eval.**

Since you have an eval, use the three-arm protocol: an A/B/C experiment on one frozen set of inputs. Claude Fable 5.2 has preserved thinking, so the Claude API checks each replayed `thinking` block against the conversation that produced it. An edit to an earlier turn either loses the later reasoning (`drop_block`) or fails the request (`error`).

Arm 1 is today's harness with its existing score. Arm 2 is that same harness with `drop_block` set in the eval runner's configuration, never in production code. Arm 3 is the fixed harness, again with `drop_block` set. Keep the inputs identical across all three arms.